**Logging the place where history may change**

A harness built on a Claude model with preserved thinking, for instance Claude Haiku 5.5 or Claude Fable 5.1, should leave what it has already sent unchanged, since the Claude API verifies replayed thinking against the earlier conversation. A single point exists where the earlier content is allowed to differ, and the harness's logs should identify it explicitly as the legitimate change. That point is compaction, the step in which a long conversation is shortened into a summary.